`data_residency` is a nested object inside the `BetaWorkspace` that the Claude API's beta Archive Workspace endpoint returns. In the example response it holds three fields: `allowed_inference_geos` is `"unrestricted"`, `default_inference_geo` is `"global"`, and `workspace_geo` is `"us"`. These are the values of the example workspace.

```json
"data_residency": {
  "allowed_inference_geos": "unrestricted",
  "default_inference_geo": "global",
  "workspace_geo": "us"
}
```